When an Azure subscription that you're linking has no Claude model deployed, deploy one and repeat the link in the Verification Portal for Claude Platform. If a deployment already exists, your account team is the next stop. That is the procedure for the message “No Claude usage found in Microsoft Foundry for this subscription”, and it begins with checking that you do use Claude there. One exception holds: skip relinking and go to the account team if your customers use Claude through your product.